Every new customer of Rafael's travel-booking app gets an email with a long server address to paste into Claude. He would like people who have never heard from him to come across the integration by themselves.

Claude's directory serves that purpose. His integration is an MCP server, which Claude users see as a connector, and publishing it in the directory lets people find it in claude.ai on the web, in the Claude desktop and mobile apps, and in Cowork. Publication is conditional: Rafael submits the connector for review, and it appears in the directory only after Anthropic approves it. That differs from his current method, a custom connector, which is added by URL with no review by Anthropic. A remote server, hosted on his infrastructure and reachable over the internet, is the recommended kind for a directory listing.